`user_message_uuid` and `user_message_uuids` also appear on turns that Claude Code starts itself, such as a resume. The Claude Agent SDK for TypeScript added this in version 0.3.265, placing both fields on the first reply and on the result of such a turn. On these turns the fields name the messages the host sent that Claude Code picked up mid-turn, which lets the host see that those messages were taken into a turn it did not start.